`issuer`, `authorizationUrl` and `tokenUrl` are string attributes of `inferenceIdpOidc`, the OpenID Connect (OIDC) identity provider object in Claude Desktop on 3P since version 2.7032.0. `issuer` is an HTTPS issuer that offers OIDC discovery. Its value is the provider's discovery URL with `/.well-known/openid-configuration` removed, and it ends with a slash if the `issuer` value in the discovery document ends with one. `authorizationUrl` and `tokenUrl` are the HTTPS authorization and token endpoints, used together when no issuer is set. An administrator sets either `issuer` or both URLs.